**Same cloud, different account boundary**

Two offerings on one cloud can bind thinking blocks to different things. Amazon Bedrock uses the AWS account, while Claude Platform on AWS uses your organization. Claude Models on Google Cloud uses the project when Google managed and the organization when Anthropic managed. The Claude API and Microsoft Foundry use the organization too. For account-bound models such as Claude Haiku 5.5, this unit is what preserved thinking treats as your account; outside it or a linked account, blocks are dropped and not billed.